Zoom Probe SDK serves as an optional preflight gate in the Zoom plugin's `zoom-meeting-sdk-web` skill, meant for unstable first-join environments. Its checks run before `ZoomMtg.init()` or `client.join()` is called in the Zoom Meeting SDK for Web. The gate has three steps: run Probe's permissions, device and network diagnostics; apply a readiness policy of `allow`, `warn` or `block`; and proceed to the Meeting SDK join only for `allow` or an approved `warn`.